**Briefing for C# developers: the Zoom Video SDK in WinForms**

**Why there is a wrapper.** Because the Zoom Video SDK is native C++, the WinForms option in the Zoom plugin's UI Integration Guide for Zoom Video SDK Windows (anthropics/knowledge-work-plugins repository) requires a C++/CLI bridge. The chain runs from `MainForm.cs` to the wrapper `ZoomSDKManager` to `videosdk.dll`.

**What the wrapper offers.** `ZoomSDKManager` has three `bool`-returning methods: `Initialize()`, `JoinSession(String^ name, String^ token, String^ user, String^ pw)` and `StartVideo()`. It also raises three managed events. `SessionStatusChanged` has the type `EventHandler<SessionStatusEventArgs^>^`; `PreviewVideoReceived` and `RemoteVideoReceived` share the type `EventHandler<VideoFrameEventArgs^>^`.

**Order of calls.** C# code begins with `ZoomSDKInterop`, whose construction creates the C++/CLI `ZoomSDKManager`. Event subscriptions come before initialization:

```csharp
_zoomSDK = new ZoomSDKInterop();

_zoomSDK.SessionJoined += OnSessionJoined;
_zoomSDK.PreviewVideoReceived += OnPreviewVideo;
_zoomSDK.RemoteVideoReceived += OnRemoteVideo;

_zoomSDK.Initialize();
```

`JoinSession(...)` follows, and then `StartVideo()` starts the camera and preview.

**The threading rule.** Video frame events must be marshaled, meaning passed over, to the UI thread before display:

```csharp
private void OnPreviewVideo(object sender, VideoFrameEventArgs e) {
    if (InvokeRequired) {
        BeginInvoke(new Action(() => OnPreviewVideo(sender, e)));
        return;
    }
    
    _selfVideoPanel.Image?.Dispose();
    _selfVideoPanel.Image = e.Frame;
}
```

If `InvokeRequired` is true, the handler re-invokes itself with `BeginInvoke` and exits. Running on the UI thread, it disposes the old image and shows the new frame in the PictureBox.